**`claude plugin install` and `userConfig` values**

`claude plugin install` is the shell command that installs a Claude Code plugin, and it never prompts for the values that the plugin declares in its `userConfig` manifest key. When options remain unset, it prints a `userConfig options not yet set` line. Values can still be set from the shell in two ways. Each one can be passed as `--config KEY=VALUE` during the install, or a JSON object can be piped afterward to this command:

```bash
claude plugin configure --values-stdin
```